`disableAllHooks` is a Claude Code setting whose reach is wider than its name suggests. It turns off hooks, and at the same time it turns off a custom status line and a custom `@` file suggestion command. All three go off at once. The key can go in any settings file: user (`~/.claude/settings.json`), project (`.claude/settings.json`), local (`.claude/settings.local.json`), or the managed settings an organization deploys.